**Q: Creating a memory store and listing all my stores on Amazon Bedrock: is it the same URL for both?**

Yes, and only the HTTP method differs. In the beta Memory Stores API of Claude Managed Agents for Amazon Bedrock, a POST to `/anthropic/v1/memory_stores` creates a new memory store, while a GET to that path returns the list of memory stores:

```
POST /anthropic/v1/memory_stores
GET  /anthropic/v1/memory_stores
```

The first line is the create call and the second is the list call. Neither one takes a `memory_store_id` in its path. That identifier appears in the URL only for operations on a particular store or its contents.